Firewalls, snapshots and monitoring for a Hostinger VPS can be controlled by Claude from inside Claude Code. A developer who runs a virtual private server on Hostinger can therefore handle these settings without leaving the coding environment. The capability comes from Hostinger Connector, the marketplace plugin that links Claude to Hostinger's remote MCP server.